**Binding a date or time value through the Snowflake SQL API**

A readable date or time literal can be bound to a `?` placeholder in the Snowflake SQL API v2 by giving it type `TEXT` and letting Snowflake detect its format. The dedicated types need numeric strings instead. Milliseconds since epoch belong to `DATE`. Nanoseconds since epoch belong to `TIME`, `TIMESTAMP_LTZ` and `TIMESTAMP_NTZ`. Nanoseconds followed by an offset in minutes form the `TIMESTAMP_TZ` value:

```
"<nanoseconds-since-epoch> <offset-minutes>"
```

These units come from the reference in the snowflake-api skill of Anthropic's claude-tag-plugins repository.